Bulk jobs were banned from the live-commentary workspace of an esports broadcast tool, yet the service role can still see them, fetch their output and cancel them. The only thing its developer denied on Claude Platform on AWS was `aws-external-anthropic:CreateBatchInference`.

Batch processing is split across five IAM actions, and that one covers only `POST /v1/messages/batches`. The managed policy `AnthropicInferenceAccess`, attached to this role, allows the other four. For a workspace that must never hold batches, the Deny statement on the workspace ARN also lists:

```json
[
  "aws-external-anthropic:GetBatchInference",
  "aws-external-anthropic:ListBatchInferences",
  "aws-external-anthropic:CancelBatchInference",
  "aws-external-anthropic:DeleteBatchInference"
]
```

`GetBatchInference` explains the visible output, since it authorizes reading batch metadata and downloading results. Synchronous calls use the separate `CreateInference` action, so live commentary keeps working as long as an Allow policy grants it.